**Six EU AI Act roles compared, as the ai-inventory skill tests them**

The `/ai-inventory` skill in Anthropic's claude-for-legal repository (ai-governance-legal plugin) asks a lawyer to assign one of six roles when classifying an AI system. The tests below are the skill's own, and the basis recorded for a role is left for the lawyer to verify against the current Act.

| Role | Distinguishing test in the skill |
|---|---|
| Provider | Develops the system, or has it developed, and places it on the EU market or puts it into service under its own name or trademark |
| Deployer | Uses the system under its own authority, other than for personal non-professional use |
| Importer | Brings the system into the EU from a provider established outside the EU |
| Distributor | Makes the system available on the EU market while being neither provider nor importer |
| Authorized representative | Is established in the EU and acts on behalf of a non-EU provider |
| Product manufacturer | Puts a general-purpose AI system, or another AI system, into a product under its own name or trademark |

Provider and product manufacturer both turn on whose name or trademark is used, and the skill treats a product manufacturer as the provider for that product. Importer and authorized representative both involve a provider outside the EU: the importer brings the system in, while the representative acts for that provider. Distributor is defined partly by exclusion. Deployer is, in the skill's view, the most common role inside companies.

A company does not pick one row for itself. The skill assesses role and risk tier for each system separately, so a single organization can be provider of one system, deployer of a second and importer of a third, with different obligations attached to each combination.